Ingrid's approval service takes close to a minute to boot on her team's build machines. It works once it is up, yet her unattended Claude Code runs (`claude -p`) fail with an error saying that the MCP tool passed via `--permission-prompt-tool` was not found. She considered adding a pause to her script.

The setting she needs is `MCP_TIMEOUT`, which sets the per-server connection timeout for MCP servers. Before the first prompt, Claude Code waits up to that timeout, 30 seconds, for the server behind `--permission-prompt-tool` to connect. Her server needs longer than 30 seconds to start, so she should raise `MCP_TIMEOUT`.

Her version matters too. Before Claude Code v2.1.206, startup didn't wait for the server to finish connecting, so a slow-starting but healthy server also produced the "MCP tool ... not found" error.